**When the MCP tunnel proxy cannot open its TLS key**

A key file generated on the host with `openssl` is host-owned, while the `mcp-proxy` container runs as non-root UID 65532. Without world-read permission, that container is unable to open the key from its bind mount. This situation arises in the manual Docker Compose flow (no programmatic access) for MCP tunnels, a Claude Platform feature in research preview. Setting mode 644 on `data/tls.key` from the `mcp-tunnel/` directory grants the needed permission:

```bash
chmod 644 data/tls.key
```